**I can't touch the images before they go to Claude. How do I get boxes that line up?**

*Our invoices come from an upstream system that we can't modify, and Claude's bounding boxes land in the wrong place on the originals. Are we stuck?*

No. Claude's coordinates are pixel positions in the image it processed, meaning your image after resizing to the model's limits. Recompute that resized size from the uploaded dimensions, then convert each coordinate to a normalized value or back onto the original. This Python helper gives the size, with standard resolution tier defaults (use 2576 and 4784 for high-resolution-tier models):

```python
import math


def resized_size(width, height, max_edge=1568, max_tokens=1568):
    def fits(w, h):
        return (
            math.ceil(w / 28) * 28 <= max_edge
            and math.ceil(h / 28) * 28 <= max_edge
            and math.ceil(w / 28) * math.ceil(h / 28) <= max_tokens
        )

    if fits(width, height):
        return (width, height)
    if height > width:
        resized_h, resized_w = resized_size(height, width, max_edge, max_tokens)
        return (resized_w, resized_h)

    aspect_ratio = width / height
    lo, hi = 1, width
    while lo + 1 < hi:
        mid = (lo + hi) // 2
        if fits(mid, max(round(mid / aspect_ratio), 1)):
            lo = mid
        else:
            hi = mid
    return (lo, max(round(lo / aspect_ratio), 1))
```

Divide x by the resized width and y by the resized height, then multiply by the original dimensions.